You raised the tool-call concurrency on your poller, yet the session's calls still run one at a time. In self-hosted Claude Managed Agents (beta), check whether `ant beta:worker poll` delegates work items to a script through `--on-work`. In that mode the `ant` CLI poller disregards its concurrency flag, and it disregards the idle timeout flag too. The fix is to move `--max-concurrent-calls` and `--max-idle` to the `ant beta:worker run` command that your script starts.